**The Letta and Browserbase webinar on Claude Opus 4.8 has each company's CEO speaking, right?**

That holds for only one of them. In Anthropic's on-demand webinar "Building Agents with Claude Opus 4.8: Live Demos with Letta and Browserbase," Letta is represented by Charles Packer, its CEO and co-founder. Browserbase is represented by Shrey Pandya, who is a growth engineer there. The third featured speaker is Omeed Mariani, who works in Applied AI at Anthropic and is described as a member of Anthropic's technical staff. The lineup is therefore one chief executive, one growth engineer and one Anthropic team member.